**Q: Speed aside, what did Wiz gain by having its own Go version of pypdf rather than using the open-source Python library?**

Ownership and consistency, according to Anthropic's Wiz customer story. The migration, done with Claude Code, gave Wiz's Data Security Posture Management (DSPM) team full ownership of its PDF parsing for the first time.

The team consolidated fragmented implementations into a single codebase that runs consistently across CLI tools, cloud buckets, and virtual machines. For customers, that means consistent, faster scanning results regardless of where their files live. The team could also directly patch issues that had been unfixable in the open-source library, such as inadequate Hebrew language support.